**DNS login when the key is in Google KMS**

If your signing key for the official MCP Registry is stored in Google KMS, you identify it by its resource path rather than passing a private key value. Wait until the TXT record on your domain's apex has propagated, set your project, keyring and key names, and log in. The Registry is in preview and may see breaking changes or data resets. The subcommand for this case is `google-kms` under `mcp-publisher login dns`.

```bash
MY_DOMAIN="example.com"
MY_PROJECT="myproject"
MY_KEYRING="mykeyring"
MY_KEY_NAME="mykey"

mcp-publisher login dns google-kms --domain="${MY_DOMAIN}" --resource="projects/${MY_PROJECT}/locations/global/keyRings/${MY_KEYRING}/cryptoKeys/${MY_KEY_NAME}/cryptoKeyVersions/1"
```